**After `claude plugin eval` finished, it printed `Published:` and a link. My colleague never gets that line. What's going on, and can I turn it off?**

Claude Code publishes the HTML report as a private artifact and prints `Published: <url>` when you're signed in with a claude.ai subscription and artifacts are available for your account. When no such line appears, for example under API-key authentication, the local `report.html` is the report. That may be your colleague's situation. Runs started by a Claude Code session also stay local by default.

To keep your own report local, add `--no-publish`:

```bash
claude plugin eval . --no-publish
```